**Q: Am I right that the employment-legal handbook skill wants to know why I'm making a change, and not just the new wording?**

You are. Step 1 of the `handbook-updates` skill in Anthropic's employment-legal plugin tells Claude to establish three things: which section is changing, what the new language is, and why. The reasons it lists are a legal requirement, a policy decision or cleanup. Step 2 then has Claude read the current handbook section and show a diff, with the old language marked `-` and the new language marked `+`:

```diff
- [old language]
+ [new language]
```

That diff appears again at the top of the skill's output, under the heading "Change".